Dmitri wrote a scheduled shell job that asks an MCP (Model Context Protocol) server for new events. The job never shows anything that happened between runs, and he had also expected the command to keep checking until he stopped it.

Both surprises come from how `events/poll` works in the MCP Inspector CLI. It is a single request and not a poll loop. Without `--cursor`, the poll starts from now and returns nothing that happened before it, which is why his runs miss the earlier events.

His script has to drive the loop. It saves the `cursor` from each result and passes that value back as `--cursor` on the next call:

```bash
mcp-inspector --cli https://example.com/mcp --protocol-era modern \
  --method events/poll --event-name deploy.completed --cursor "$CURSOR"
```

The method is part of the Events extension, which needs the 2026-07-28 protocol or later, so `--protocol-era modern` stays on every call.